**Decision guide: three questions for leaders introducing human-agent teams**

Human-agent teams are groups in which people work alongside AI agents, with agents preparing work and people reviewing it and making the decisions. The answers below draw on Anthropic's article "Turning conversation into knowledge: how Slack builds human-agent teams," which reports a conversation with Slack Chief Product Officer Jaime DeLanghe.

**Should we wait, or launch something large?**
DeLanghe advised neither. She recommended starting soon and starting small: put a group of people in a shared channel with Claude, hand them the same set of resources, and let them work. Anthropic's article attaches a condition to its prediction about what follows. If Slack's experience is any guide, it says, the things that group builds will spread on their own.

**Our usage figures are rising. Does that show the effort is succeeding?**
Rising figures show that adoption is under way. The article recommends treating usage metrics, meaning measures of activity such as token usage, as a pulse check rather than as proof of value, since activity does not tell a leader that adoption is working.

**Can a better dashboard prove the business benefit?**
The article says it cannot. No clean method exists, it states, for proving that the way people use AI tools produces better business results, and no dashboard or usage stat will prove it for you. DeLanghe described the link between tool use and results as something that still takes "a lot of leaps of faith." The article's advice to leaders facing this gap is to be ready to rely on their own judgment.